**Worked example: an RBAC group from creation to deletion in Rust**

An administrator needs a temporary RBAC (role-based access control) group for a project team and scripts it with the Anthropic Rust SDK (anthropic-sdk-rust). The `client` and each params value in the code are already built, and the comments name the params type and the type that awaiting returns.

```rust
// RbacGroupCreateParams -> RbacGroup
let group = client.organization().rbac_groups().create(create_params).await;

// MemberAddParams -> RbacGroupMember
let member = client.organization().rbac_groups().members().add(add_params).await;

// MemberRemoveParams -> DeletedRbacGroupMember
let removed = client.organization().rbac_groups().members().remove(remove_params).await;

// RbacGroupDeleteParams -> DeletedRbacGroup
let deleted = client.organization().rbac_groups().delete(delete_params).await;
```

The first call is `POST /v1/organizations/rbac_groups`. Before making it, the administrator can look at current groups with `list(RbacGroupListParams)`, which sends `GET` to that path and returns `Page<RbacGroup>`.

Adding a member is `POST /v1/organizations/rbac_groups/{rbac_group_id}/members`. To check who is in the group afterward, the script calls `members().list(MemberListParams)`, a `GET` on the same path that returns `Page<RbacGroupMember>`. Listing is the only read available here, because group members have no `retrieve` method. They have no `update` method either, which sets them apart from `client.organization().workspaces().members()`, where both exist.

The group itself can be read and changed. At `/v1/organizations/rbac_groups/{rbac_group_id}`, `retrieve(RbacGroupRetrieveParams)` sends `GET` and `update(RbacGroupUpdateParams)` sends `POST`, and both return `RbacGroup`.

When a person leaves the team, `remove` sends `DELETE /v1/organizations/rbac_groups/{rbac_group_id}/members/{user_id}`. At the end of the project, `delete` sends `DELETE /v1/organizations/rbac_groups/{rbac_group_id}`. The verbs differ by level: a member is taken out with `remove`, and a group with `delete`.